**ThunderPhone: setting up a phone agent from Claude**

ThunderPhone is a voice AI platform whose phone agents answer and place real calls. Its connector is listed in the Claude marketplace on claude.com, and adding it gives Claude access to the user's ThunderPhone workspace. The listing summarizes the purpose as building, testing and running AI phone agents from Claude, which covers creating agents, getting numbers, placing calls, running test suites and campaigns, and reviewing recordings and transcripts.

Setup involves two choices: where the agent comes from, and where its phone number comes from.

An agent can be new or imported. For a new one, the user describes the agent in plain language, and Claude creates it through the connector. The same workflow includes picking a voice and languages, attaching a knowledge base, and deploying the agent. A user who has already built agents elsewhere can import them from four named services: Vapi, Retell, ElevenLabs or Bland.

Phone numbers also have two routes. The connector can search for numbers and provision them from within Claude. Alternatively, a user can bring their own SIP/VoIP numbers, meaning internet-telephony numbers that they already hold.

| Component | Starting fresh | Reusing what exists |
|---|---|---|
| Agent | Create it from a plain-language description | Import from Vapi, Retell, ElevenLabs or Bland |
| Number | Search for and provision one | Bring SIP/VoIP numbers |